**Removing reasoning text from Claude Haiku 4.5 responses**

When thinking is on and nothing else is specified, Claude Haiku 4.5 fills its reasoning blocks with summary text. Claude Opus 4.5, Opus 4.6 and Sonnet 4.6 do the same in the Claude API, since `"summarized"` is the default for all four. An application that only shows final answers can ask for empty blocks by setting `display` to `"omitted"` inside the `thinking` object. A stream then sends no thinking text, and the answer starts sooner.